Oleg's developers write JavaScript and Rust, and their Claude Code cloud sessions need to install public packages. His organization has the unified HIPAA configuration applied, and as an Owner he is deciding how much to open for members' personal environments, including **Default**.

The choice is the **Domain allowlist** row, which appears under the **Allow network egress** toggle at **Organization settings > Capabilities**:

- **Package managers only** allows the npm, Yarn, PyPI, and crates.io registries and a few other hosts, such as Ubuntu's package archives and `raw.githubusercontent.com`. Sessions don't get the whole default allowlist, the set of package registries, GitHub, and cloud SDKs that **Limited** access normally includes.
- **None** allows only the hosts listed under **Additional allowed domains**.

Oleg selects **Package managers only**, since it covers npm and crates.io, and adds any other host by its exact name under **Additional allowed domains**.